Scriptivox, a transcription plugin for Claude that can send a bot to record a Zoom, Google Meet, Teams or Webex call, includes tools for meetings and for automations. The meeting tools in its list are these:

```
open_meeting_bot
list_scheduled_meetings
cancel_scheduled_bot
get_meeting_participants
```

Its automation tools are these:

```
create_automation
list_automations
get_automation_run
```